**Setting lab cutoffs for a Phase 2 NASH study: where do I see precedent?**

*We're arguing over inclusion and exclusion rules for a Phase 2 NASH protocol, especially the HbA1c threshold. It would help to know what earlier studies settled on. Can Claude get down to actual lab values, or only general summaries?*

Claude's ClinicalTrials.gov connector can show what prior studies typically used for eligibility, and you can request specific lab-value cutoffs. For example:

```
What eligibility criteria do Phase 2 NASH trials typically use? Show me HbA1c cutoffs
```

Naming the lab value tells Claude which threshold you care about. The connector's `search_by_eligibility` tool supports keyword searches in inclusion/exclusion criteria text, such as "HbA1c > 8%", and `get_trial_details` returns the full eligibility criteria for a trial identified by its NCT number.